**Our project is stuck on TypeScript Agent SDK 0.2.x for a while. What does the smallest V2 session look like, just saying hello to Claude?**

Create the session, send a message, then loop over the stream:

```typescript
import { unstable_v2_createSession } from "@anthropic-ai/claude-agent-sdk";

await using session = unstable_v2_createSession({
  model: "claude-opus-4-7"
});

await session.send("Hello!");
for await (const msg of session.stream()) {
  // handle each message
}
```

`unstable_v2_createSession()` takes the model option, `session.send()` is awaited, and `session.stream()` is consumed with `for await`. The `await using` declaration needs TypeScript 5.2+ and closes the session when the block exits.

The code applies to Agent SDK 0.2.x or earlier only. The V2 session API is unsupported and was removed in 0.3.142, where `query()` is the replacement.